**Are there ready-made examples of slash commands written for Claude Code plugins?**

Yes. Anthropic's claude-plugins-official repository on GitHub contains a plugin called plugin-dev, and its command-development skill ships an examples file at `plugins/plugin-dev/skills/command-development/examples/plugin-commands.md`. The file presents ten example slash commands designed for Claude Code plugins, each showing a plugin-specific pattern:

1. Simple plugin command
2. Script-based analysis
3. Template-based generation
4. Multi-script workflow
5. Configuration-driven deployment
6. Agent integration
7. Skill integration
8. Multi-component workflow
9. Validated input command
10. Environment-aware command

The early examples show the format well. The simple plugin command, for instance, states a use case, names its file (`commands/analyze.md`), gives the full Markdown for the command and lists its key features.